**Switching MCP off for an organization in Claude Code**

An administrator wants users' existing MCP servers to stop loading and wants new `claude mcp add` attempts rejected with the enterprise-policy error. Previously configured servers drop out by each user's next session. A small group that still loads under exclusive control remains, for example servers provided through the `managedMcpServers` setting. The way to get this result is to deploy `managed-mcp.json` with no servers in it:

```json
{"mcpServers": {}}
```